**New to this. Our Claude Enterprise MCP tunnel on Docker Compose shows a 401 in the proxy log and nobody has even signed in yet. Did I misconfigure something?**

No. A `status` of `401` on a `request completed` line in the log of `mcp-proxy`, the tunnel stack's proxy, is normal before sign-in. That field reports your MCP server's response, and servers behind the tunnel must require OAuth. Continue with the test: a member of your organization clicks **Connect** on the connector in their claude.ai connector settings, signs in, and asks Claude to use one of its tools. That call should log `200` or `202`. A `401` for the call after sign-in is a failure to investigate.